A developer of a contract-drafting tool configured two backup models for declined requests. He removed a setting in the first backup and assumed the second would inherit that change, but the second retry carried the setting again.

With the Claude SDKs' beta refusal fallback middleware, every retry begins from the original request and applies exactly one entry of the fallback list. Entries never accumulate. For each field:

- A value in the entry replaces the request's value.
- `null` removes the field from the retry.
- An omitted field keeps the request's value.

For `output_config`, those three rules apply to each subfield separately, so an entry can change one subfield and leave the rest.

To drop `speed` from both retries, he repeats this field in both entries:

```json
{"speed": null}
```